A moving company's agents ask an assistant for help with complaint tickets. The developer fears that saved policy files must all be read every time, even those unrelated to the ticket.

The memory tool, on Claude 4 and later models, reads on demand, and Anthropic's customer service example shows this in two calls. Asked to help respond to a ticket, Claude first requests a listing:

```json
{"command": "view", "path": "/memories"}
```

The application reports two XML files, `customer_service_guidelines.xml` and `refund_policies.xml`. Claude then opens the relevant one:

```json
{"command": "view", "path": "/memories/customer_service_guidelines.xml"}
```

Each object above is the `input` of a `tool_use` block. The file says to address customers by their first name and to use empathetic language, and Claude draws on that guidance when it offers to craft the response. The refund file stays unopened in that exchange.